**Q: I build web apps. I assumed Claude's browser extension only sees the visible page, so I'd have to paste errors into the chat myself. True?**

No. Claude in Chrome, Anthropic's Chrome extension for paid plans (Pro, Max, Ultra, Team, and Enterprise), can read browser console output directly. That covers errors, network requests, and DOM state, meaning the current structure of the page.

For a developer, the benefit is finding and debugging problems without leaving the browser. If a page misbehaves, you can ask Claude to look at the console errors and network requests and help identify the issue.